**I requested Claude activity summaries from January 15 to January 18 and got three rows, not four. Bug?**

That is the expected result. The Claude API's Get Activity Summaries endpoint (Claude Enterprise plan, API key with the `read:analytics` scope) counts `starting_date` as part of the range and leaves `ending_date` out of it.

```
GET /v1/organizations/analytics/summaries?starting_date=2026-01-15&ending_date=2026-01-18
```

This request yields entries for January 15, 16 and 17. To include January 18, set `ending_date=2026-01-19`.

The entries arrive in the `data` array, one for each day, sorted from the earliest date to the latest. The response wrapper is the `data` / `next_page` envelope that the other analytics list endpoints also use.